**One CA, three clusters, MCP tunnels on Claude Enterprise. Doable with setup tokens?**

Not with setup tokens. Under that option the tunnel stack's setup component creates and adds the certificate authority (CA), and a setup token doesn't allow several clusters to share one. Sharing a CA across clusters is one of the reasons to use your own certificates. You create the CA, and an Owner or Primary Owner adds it in claude.ai. From there, either let the setup component issue and renew the server certificate ("your own CA"), or issue it yourself ("your own server certificate"). The second is required if you deploy with `kubectl apply` or Kustomize, or if the CA key must stay out of the deployment.